Helen runs reporting for a chain of fitness studios. The answer memos she gets from Claude Cowork contain what she needs, but she rearranges each one into the layout her managing director prefers, and she rereads every line with equal care because she can't tell which parts deserve scrutiny.

Two small changes give her a better draft. First, she drops a past memo that she likes into the working folder, the folder Cowork reads from. Cowork then matches that example's structure and voice.

Second, she adds one phrase to her prompt:

```
flag anything you're not confident about
```

With uncertain points marked, she knows where to look first when she reviews the draft. The example file shapes how the memo reads, and the added phrase directs her review.